Labels such as "new feature" or "data processing activity" are too thin for accurate privacy triage, according to Anthropic's claude-for-legal privacy-legal plugin. Seven points need specifics before a classification: the data categories; the people the data is about, whether customers, employees or third parties; the problem being solved; fresh collection versus reuse of existing data; any vendor, new or existing; any automated decision-making that affects someone; and the deployment setting, from internal to customer-facing to public. Claude asks about these, when the request is vague, in Step 1 of the use-case-triage skill.